# Reading the MCP tunnel proxy's log

The tunnel stack of a Claude Enterprise MCP tunnel includes a tunnel client, which connects to Anthropic's tunnel endpoints, and a proxy, which sends requests to MCP servers according to its routes. Proxy errors go to the proxy's log. Helm adds a second location: startup errors from a new pod appear in its `check` container. Whatever setting you edit in response, apply the change afterward. Research preview tunnels are covered from release 3.0.0.

## A name without a route

On Docker Compose, two files have to agree. `config/tunnel-client.yaml` lists names under `servers`, and `config/mcp-proxy.yaml` holds the routes. The fix for `no route for host` is a route in the proxy's file for each of those names.

## A domain that isn't the tunnel's

The line `refused inner TLS handshake` includes a `tunnel_domain` field. An Owner can open the tunnel's page under **Organization settings > Tunnels** in claude.ai for comparison. When the logged value and the page differ, correct the wrong tunnel domain or ID.

## A connection from outside

How to read `connection from a non-loopback address` depends on the deployment.

| Deployment | Meaning | Response |
| --- | --- | --- |
| Helm | Something other than the pod's tunnel client connected to the proxy. | Confirm that `networkPolicy.ingress.enabled` is `true` and that the cluster's network plugin enforces NetworkPolicy. |
| Docker Compose | The warning is logged for each request. | Treat it as expected when `peer_addr` is the `tunnel-client` container's address. |

On Helm, both checks are needed: the chart value and the network plugin's enforcement.